An app that loads the Zoom Apps SDK from the CDN should pick up the SDK without declaring its own `zoomSdk` variable, because `window.zoomSdk` is already defined there. The Zoom plugin for Claude recommends either importing the SDK through NPM or assigning it to a differently named constant:

```js
const sdk = window.zoomSdk
```

Writing `let zoomSdk = ...` in that setup produces the failure that the plugin's checklist "Forum-Derived Top Questions (Zoom Apps)" labels "zoomSdk redeclaration".